**Q: What does the secret-catching hook in plugin-dev actually look for?**

The secret detection example in the plugin-dev plugin's hook-development advanced reference (`anthropics/claude-plugins-official`) takes `.tool_input.content` from the hook input and tests it with one `grep -qE` pattern. The pattern wants a keyword (an `api key` form such as `api_key`, `api-key` or `apikey`, or `password`, `secret` or `token`), then up to 20 characters of anything and an optional quote mark, then a run of 20 or more alphanumeric characters. A match writes a deny decision with the reason "Potential secret detected in content" to stderr and exits 2. With no match, the script exits 0.

```bash
#!/bin/bash
input=$(cat)
content=$(echo "$input" | jq -r '.tool_input.content')

# Check for common secret patterns
if echo "$content" | grep -qE "(api[_-]?key|password|secret|token).{0,20}['\"]?[A-Za-z0-9]{20,}"; then
  echo '{"decision": "deny", "reason": "Potential secret detected in content"}' >&2
  exit 2
fi

exit 0
```